**Identifying a failed work item in a self-hosted sandbox trace**

When handling of a work item fails, its OpenTelemetry span tells whether a request was the cause. A request that ended the handling passes its own span's value up to `error.type`, while every other failure is recorded as `client_error`. To locate the item, read its ID from `anthropic.environment.work.id`, its environment from `anthropic.environment.id`, and its owning session from `anthropic.session.id`, all strings. These values sit on `anthropic.environment.work`, which the `ant` CLI and the Python, TypeScript, and Go Anthropic SDKs emit.